**`/web-setup` under the unified HIPAA configuration**

`/web-setup`, the Claude Code command for quick setup, is unavailable in a Claude Enterprise organization that has the unified HIPAA configuration applied. Quick setup is off under that configuration, and the limit remains after an Owner turns cloud sessions on. Developers who want to use GitHub with cloud sessions connect it in the browser instead. Connecting a github.com account also depends on an Owner having turned GitHub on at Organization settings > Connectors.